Workload authorization grants are signed by a self-hosted Claude Managed Agents deployment and accepted by an authorization server. A realm in Keycloak, an open-source identity and access management server, can be configured as that server. Keycloak doesn't check `typ`, `agent_id`, or `resource` in a grant. The setup steps compensate for those missing checks, so the administrator performs every one of them and leaves each default alone unless a step changes it.